On direct quotes from user interviews, the synthesize-research skill in Anthropic's product-management plugin (anthropics/knowledge-work-plugins on GitHub) gives three rules. Good quotes are specific and vivid, not generic. They are attributed to a participant type and not a name; the skill's illustration is "Enterprise admin, 200-person team" instead of "Sarah". And a quote counts as evidence, not as a finding, because the finding is the researcher's interpretation of what the quote means.